"Update to latest version" is the option in an artifact's Share menu that shows your changes after the artifact is already on your Claude profile. Until you click it, people see the earlier version. The update goes through the same safety and policy check used when the artifact was first added, and the earlier version stays visible until the update passes. Artifacts made from a template, like decks and designs, work differently: once changed, they come off the profile and stay off until an update passes. Claude profiles are in beta on Ultra plans, and updating profile artifacts isn't possible on Pro, Max, or Free.